# Worked example: a Managed Agents client restarts mid-turn

Suppose a TypeScript process runs Anthropic's reference custom tool loop for Claude Managed Agents (beta, `@anthropic-ai/sdk` 1.19.0 or later) and crashes just after its user approves a custom tool call. Here `sessions` is the SDK's `beta.sessions` client.

On restart the loop first calls `sessions.events.stream(session.id)`, so that anything emitted while it reads history is not missed. It checks `sessions.retrieve(session.id)`, finds a status other than `terminated`, and continues. It resets its seen IDs, calls and states, as it does on every reconnect, and replays the full output of `sessions.events.list(session.id)`:

1. `user.message` from an earlier turn sets the finished flag `done` to false.
2. `session.status_idle` with a stop reason other than `requires_action` sets `done` to true and clears pending calls.
3. A second `user.message` resets `done`. Either `session.status_running` or `user.define_outcome` would do the same.
4. `agent.custom_tool_use` with `evaluated_permission` of `ask` is recorded.
5. `session.status_idle` with `requires_action` leaves `done` false.
6. `user.tool_confirmation` with `result: "allow"` appears.

Event 6 depends on this check:

```typescript
if (!("id" in event) || seen.has(event.id)) return;
if (event.processed_at) {
  seen.add(event.id);
} else if (event.type === "user.tool_confirmation") {
  return;
}
```

With `processed_at` set, and no earlier processed confirmation for that `tool_use_id`, the allow is the decision and the tool runs. Without it, the confirmation is still in the queue, where the server can drop it, so the loop disregards it and leaves its ID unseen. A processed copy arriving later is then accepted.

Had the history held `session.status_terminated` or `session.deleted`, the recorded calls would have been cleared. A tool that was executing during the crash runs again, so tools must be safe to repeat.